**Q: We have one big monorepo and my team owns a small part of it. What's the right way to set this up in Claude Security? I worry that narrowing it down will blind Claude to shared code.**

Set a folder scope on the repository instead of scanning all of it, and exclude any folders you don't need covered. This is the recommended setup for large repositories and monorepos in Claude Security, which is in beta on Enterprise plans.

Narrowing the scope doesn't cut Claude off from the shared code. It can still pull context from the rest of the codebase when it needs to. One separate limit applies to repository size: Claude Security doesn't support repositories over 50 GB.